Strict tools and structured outputs share one rule for interrupted streams on the Claude Messages API: the partial output is not a starting point. Ordinary streams can be recovered by capture-and-resume, in which the client saves what arrived and sends a new request to obtain the rest. A stream that uses either of these two features is the exception. The client discards whatever it received and sends the request again, without asking Claude to continue from the fragment.